**Agent-written plans in Claude Managed Agents**

An agent can write a program, known as a plan, and start a run that follows it. Two kinds of agent are available to the plan: saved ones named in `predefined_agents`, and unsaved inline ones that the plan defines on its own. Such a run is a workflow run. Claude Managed Agents exposes the capability in its beta Create Agent endpoint (`POST /v1/agents`, with `managed-agents-2026-04-01` in `anthropic-beta`) as the `workflows` member of `multiagent` type `multiagent_20261001`, which is on by default.

```json
{"multiagent": {"type": "multiagent_20261001", "workflows": {"type": "enabled"}}}
```